**Clearing, snoozing and archiving Linear notifications**

To snooze a single Linear notification or mark just that one as read, a caller passes its `id` and an input holding `snoozedUntilAt` or `readAt` to `notificationUpdate(id, input: {readAt, snoozedUntilAt})`. Marking the whole inbox read in one call is the job of `notificationMarkReadAll(input)`. When a notification should be archived, the mutation is `notificationArchive(id)`. All three belong to Linear's GraphQL API and appear in the reference shipped with the `linear-api` skill of Anthropic's claude-tag-plugins repository.